The RTMS (Real-Time Media Streams) approach, as the partner-built Zoom plugin's RTMS bot guide presents it, suits four situations: you only need to observe or transcribe with no interaction, you want invisible operation, you are processing external meetings (with permission), or you want minimal resource usage. For bots that should be visible participants with full meeting control, the guide names a different option, the Meeting SDK Bot (Linux). The plugin is part of Anthropic's knowledge-work-plugins repository.